Each night, Marcus's job loops through every add-on release in his Claude Enterprise organization, while a teammate's separate tool reads and validates add-ons at the same hour. He wanted to know how fast his loop can go and whether the teammate's traffic counts against him.

It can. The Get Plugin Version endpoint of the Claude API's Plugins API has a rate limit of 300 requests per minute, and all Plugins API `GET` and validation requests draw on that same allowance. The limit applies to the organization the key was created in; for a key with no organization of its own, it applies to the parent organization. If both tools use keys created in the same organization, Marcus has to pace his loop so their combined traffic stays within 300 a minute.